**Q: Customer clicks the Linked billing button. What's the first thing my server does? I was going to keep any temporary values in the browser.**

Generate two values and keep them on your back end. One is a `state` value. The other is a PKCE code verifier, a random secret proving that your back end started this approval. Store both server-side, tied to the browser session and to the customer's record. Each has a job later in Claude Platform's Linked billing flow (beta): you compare the callback's `state` with the stored one to confirm that the same browser came back, and you send the verifier in the code exchange. With both stored, send the pushed authorization request to `auth.claude.com`.